### Paused turns continue, truncated text ends the run

Two unfinished-looking turns lead to different outcomes in the Claude API's Python tool runner, a beta helper. If a server-side tool reaches its iteration limit and the turn stops with `pause_turn`, the runner picks the turn up again without application code. If Claude's text answer is truncated, that text simply stands as the runner's final message. This description holds as of version 1.1.0 of the `anthropic` package; code pinned to an older release should not count on self-resuming pauses.